A 404 during cleanup of files that Claude gave a user is the Compliance API's answer for a `claude_file_` ID whose file has already been deleted. IDs saved from a claude.ai chat can be submitted ahead of the chat's deletion or following it. One caution for Claude Enterprise organizations: use by a different chat or project does not protect the file, which is removed anyway with no recovery window. The endpoint that behaves this way is Delete file, which requires `delete:compliance_user_data`.